Hobbyists describe a bracket or a cable clip, and a 3D-printing assistant on the Claude API writes a mesh file. Its developer wants to rotate each part while reviewing eval cases, but the report offers the mesh only as a download.

The prebuilt full viewer in the `/claude-api hillclimb` workflow renders `image`, `svg`, `html`, `pdf`, `json` and `text` attachments. Anything else appears as a download chip. When a flow needs more than that, the viewer can be extended in two steps. First, edit `ArtifactView` in `report/frontend/atoms.jsx`. Then rebuild:

```bash
frontend/scripts/build.sh
```

There is a catch: those frontend sources are not extracted with the claude-api skill, so the skill's extracted files alone don't include what this edit needs. The change also concerns only the full viewer, since the lite report renders no artifacts and just links each trace file.